# Skills in Claude Desktop for Claude for Government: what they are and where they come from

In Claude Desktop for Claude for Government, a skill lets you teach Claude a workflow one time and then reuse it. It consists of a set of instructions and can also carry scripts and resources. Claude loads the skill when a task matches it.

A user's skills have three origins. The first is the user: you can create skills or upload them yourself. The second is your administrators, who deliver plugins, and a skill bundled in such a plugin arrives with it. The third is the app itself, since Claude Desktop ships with skills for common document tasks, for example working with spreadsheets and presentations. Claude loads these built-in skills automatically when a task calls for them.

The first origin depends on a permission. An administrator setting named **Let members create skills** decides whether members may create or upload skills of their own.

To see your skills, open **Plugins > Skills**. Earlier versions of Claude Desktop put the same list under **Customize > Skills**. On that page you can switch on or off the skills that you created or uploaded, and you can delete one of them by opening it.

Skills that you create or upload are stored on your device. A skill that you wrote on an office desktop is therefore available only on that desktop, and a laptop won't have it unless you move the skill to that computer.